**Where `conversationId` goes**

The key `conversationId` carries an OpenTelemetry conversation ID for one call made with the Anthropic PHP SDK. Its path has three steps: the call's `requestOptions` argument, then an `openTelemetry` array inside it, then `conversationId` with the ID string as its value. Because it is placed in the request options, it applies to that call. The example sends a Messages request to `claude-opus-5-6` using an `Anthropic\Client` stored in `$client`.

```php
$message = $client->messages->create(
    maxTokens: 1024,
    messages: [['role' => 'user', 'content' => 'Hello, Claude']],
    model: 'claude-opus-5-6',
    requestOptions: ['openTelemetry' => ['conversationId' => 'conv_42']],
);
```